**Worked example: moving a repository to read-only in a Claude Tag Bundle**

A Claude Tag Bundle can grant Claude access to GitHub repositories through two lists, one for write access and one for read-only access. Suppose that an administrator wants to move one repository from the write-access list to the read-only list with the beta Organization API.

The administrator first reads both lists with Get Bundle Repositories:

```
GET /v1/organizations/claude_tag/bundles/{bundle_id}/repositories
```

Repositories appear under their current names. The response omits access to a personal account's repositories and any access that Claude's GitHub App cannot use now.

Next comes Update Bundle Repositories:

```
POST /v1/organizations/claude_tag/bundles/{bundle_id}/repositories
```

A move requires both lists in the request, so the administrator sends the write-access list without the repository and the read-only list with it. Each list that is sent replaces the stored one. The repository is an entry that the read-only list does not yet hold, so it must be available to the organization. In other updates, a list can be left out to stay unchanged, or sent as null or empty to be cleared.

The access that the read omitted stays as it is after this update. One exception exists: adding an `owner/*` entry removes access to a repository that Claude's GitHub App no longer reaches in that GitHub organization.

Two general rules affect the result. If a colleague sends another repository update afterward, that later update wins. If the Bundle is one of those managed in claude.ai, the request returns 400. Both rules also hold for Update Bundle and Update Bundle Plugins.